The `hooks` key of Claude Code managed settings is where an administrator of Claude Desktop on 3P writes hooks that should run for every user. A hook runs at set points in a session. Its scripts belong on the device, in a location where users can't change them. Deployment to each device follows the procedure called "Add a key to Claude Code managed settings", because new managed settings can replace Claude Desktop's policy, including the sandbox.